A Usage and Cost Analytics API request grouped by project, by project tag or by both can span up to 31 days. The same range holds when the request adds a project or project tag filter, when it sets `time_bucket_width` to `1d` for daily rows, and when it goes to the usage endpoint for token usage. Shorter time buckets and other dimensions fall under separate limits. These groupings are in beta for Claude Enterprise organizations with access to project tags.